**Replaying old sessions on a newer SDK**

Ravi maintains an analytics tool that walks through archived agent sessions and counts file reads. He moved to TypeScript Agent SDK v0.3.317, which removed `"file_unchanged"` from `FileReadOutput`, the `Read` tool's result type. His archive was produced by Claude Code versions before v2.1.317, so he still has to handle that value. His stopgap of casting everything to `any` discards type checking.

The precise fix is to declare the removed type and cast the Read call's `tool_use_result` to a union of both types. `SDKUserMessage` comes from `@anthropic-ai/claude-agent-sdk`, and `FileReadOutput` comes from `@anthropic-ai/claude-agent-sdk/sdk-tools`.

```typescript
import type { SDKUserMessage } from "@anthropic-ai/claude-agent-sdk";
import type { FileReadOutput } from "@anthropic-ai/claude-agent-sdk/sdk-tools";

type FileUnchanged = {
  type: "file_unchanged";
  file: { filePath: string };
  source?: "seeded";
};

function readResult(message: SDKUserMessage) {
  return message.tool_use_result as FileReadOutput | FileUnchanged;
}
```

Ravi passes `readResult` the user message that carries the Read result, then checks the `type` of what it returns.